Mark removal on a Claude Platform user profile is the second step of a two-step sequence. The mark records that an end customer, one of your own customers, is eligible for zero data retention (ZDR). Removing it doesn't stop that customer's requests from being sent with ZDR. First stop sending their requests with ZDR yourself. After that, remove the mark, provided the customer doesn't also have Enterprise Frontier Safeguards through you.